A site reliability engineer at a retailer oversees two uses of Claude: a live shopping assistant and a bulk job that rewrites product descriptions. She wants to manage the load of each separately, and she also asks whether splitting them up would let her set limits beyond what the company as a whole is allowed.

Workspaces in the Anthropic API Console, introduced September 10, 2024, answer both questions. A Workspace is a distinct environment within an organization, and its rate limits, which cap how fast it can use the API, can be adjusted independently of other Workspaces. Anthropic presents this as a way to better manage load across various deployments. There is a condition: each Workspace's limits must stay within the overall organization rate limits. She can tune the assistant and the bulk job separately, but neither can exceed the organization's limits.